**Q: I'm new to the claude-tag-plugins repo. What does the enterprise-search plugin let @claude do, and how much of Glean's API does it touch?**

The enterprise-search plugin, in Anthropic's GitHub repository anthropics/claude-tag-plugins, lets @claude search across all connected sources, read documents and submit relevance feedback. Its enterprise-search skill does this through three endpoints of the Glean Client REST API:

- `/rest/api/v1/search` returns ranked results for a query.
- `/rest/api/v1/getdocuments` fetches full document details, including text.
- `/rest/api/v1/feedback` reports actions on search results so the ranker can learn.

Those three are a small part of Glean's full Client API, which has many more endpoints covering chat, collections, people and autocomplete. Glean-compatible backends may not implement those additional endpoints.